# How to add an operator to an existing calculator tool in the Anthropic Ruby SDK

This change adds exponentiation to a calculator tool that Claude uses. It assumes Ruby 3.2.0 or higher and the `anthropic` gem, installed with `bundle add anthropic`.

**1. Widen the enumeration.** The tool's input class extends `Anthropic::BaseModel` and declares each field as `required` plus a name and a type. The allowed operators are listed in `Anthropic::InputSchema::EnumOf`, so the new symbol `:**` goes there.

```ruby
class CalculatorInput < Anthropic::BaseModel
  required :lhs, Float
  required :rhs, Float
  required :operator, Anthropic::InputSchema::EnumOf[:+, :-, :*, :/, :**]
end
```

**2. Add a matching branch.** The tool class extends `Anthropic::BaseTool`, names its input class through `input_schema`, and implements `call`. Operators are matched as symbols. Skipping this step would send `:**` to the `else` branch.

```ruby
class Calculator < Anthropic::BaseTool
  input_schema CalculatorInput

  def call(expr)
    case expr.operator
    when :+ then expr.lhs + expr.rhs
    when :- then expr.lhs - expr.rhs
    when :* then expr.lhs * expr.rhs
    when :/ then expr.lhs / expr.rhs
    when :** then expr.lhs ** expr.rhs
    else raise ArgumentError, "Unsupported operator: #{expr.operator}"
    end
  end
end
```

**3. Try it through the tool runner.** The tool runner, a method in the SDK's beta namespace, executes tools automatically and spares the application a hand-written execution loop.

```ruby
anthropic = Anthropic::Client.new
anthropic.beta.messages.tool_runner(
  model: Anthropic::Model::CLAUDE_OPUS_5_6,
  max_tokens: 1024,
  messages: [{role: "user", content: "What's 2 to the power of 10?"}],
  tools: [Calculator.new]
).each_message { |message| puts message.content }
```

The runner call needs no structural edit, since it still receives `Calculator.new` in `tools`.